**`usage.cache_read_input_tokens` in a Claude Managed Agents session**

`cache_read_input_tokens` gives the total number of tokens that a Claude Managed Agents (beta) session read from the prompt cache. It is an optional int64 number in the session's `usage` object, which holds cumulative token usage and is part of the response to Create Session (`POST /v1/sessions`). Tokens used to create cache entries are reported elsewhere, under `usage.cache_creation`.

```json
"cache_read_input_tokens": 0
```